A university's research office uses Claude Enterprise, and a developer there has been encoding details into claude.ai project names, so that one title carries both a cost code and a team. Parsing those titles for reports keeps breaking.

Project tags, in beta for Claude Enterprise organizations, hold that information in structured form. Each project tag has two parts. The tag key is the category to report on, such as `cost_code`. The claude.ai interface calls a tag key simply a "tag". The value is the code itself, such as `CC-4410`, and a tag key takes either any valid value or only the values on a list that it keeps.

One project can carry several project tags, with one value for each tag key. A market analysis project could have `cost_code` set to `CC-4410` and `team` set to `research`, but it can't have two `cost_code` values at once.